Suppose an eval harness rejects the tool-calling convention of one model and accepts that of another. The first model's score drops, yet the cause is a bug in the harness, and it distorts the comparison without revealing anything about capability. Sorting failures by model exposes failure modes that only one of them triggers. For that reason, a `/claude-api hillclimb` loop that compared models on a Claude-powered app performs per-model failure classification first, then reports the gap with and without the affected attempts.